Before a renewal call with a packaging supplier, a procurement specialist named Ravi needs some background. He has to find the right agreement among everything his company has signed, see how it changed across drafts, and confirm who is on the other side of the deal.

His company's contracts live in SpotDraft, and the SpotDraft plugin from the Claude marketplace covers each of those needs. Once SpotDraft is connected, Claude can search and filter across the entire contract repository, which is how Ravi narrows the field to one agreement. Claude can then pull up that contract's details, its metadata and its version history. It can also look up counterparties, the other parties to a contract, and templates. Ravi asks Claude to find the supplier's agreement, show its versions and look up the supplier as a counterparty, all without leaving Claude.